The Squarespace plugin for Claude has features for people who already sell on Squarespace. Its listing in the Claude marketplace names three things these sellers can do: see their latest orders, add and update products, and keep their customer contacts up to date. All three tasks can happen in the same Claude conversation.